**Q: I thought Claude federation on Azure meant raw HTTP calls to the metadata service. Is there a library route that also covers our AKS pods?**

There is, for workloads that already use the Azure Identity client library. Request the Microsoft Entra token with `DefaultAzureCredential` and the scope `api://<APP_ID>/.default`, where `<APP_ID>` is the client ID of the app registration representing the Claude API audience. Then supply that token to the Anthropic SDK's identity token option, such as `identity_token_provider` in Python or `identityTokenProvider` in TypeScript.

This replaces direct calls to the Azure Instance Metadata Service or `IDENTITY_ENDPOINT`. The library selects the correct endpoint on every Azure platform, AKS with Entra Workload Identity included, and the Anthropic SDK handles the Workload Identity Federation exchange and refresh.